The `Notification` hook event in Claude Code uses its `matcher` to filter on notification type. Values include `permission_prompt`, `idle_prompt`, `auth_success`, `auth_storage_failure`, `elicitation_dialog`, `elicitation_url_dialog`, `elicitation_complete`, `elicitation_response`, `agent_needs_input`, `agent_completed`, `quota_auto_resume_fired`, `quota_auto_resume_stale`, `quota_auto_resume_disabled`, and `plugin_notification`. Several types can be listed with `|` or `,`, and omitting the matcher makes the handler run for every notification.

```json
{
  "hooks": {
    "Notification": [
      {
        "matcher": "permission_prompt",
        "hooks": [
          { "type": "command", "command": "/path/to/notify.sh" }
        ]
      }
    ]
  }
}
```